Creating, updating or deleting a Zoom workspace calls for an admin OAuth scope, namely `workspace:write:workspace:admin`, `workspace:update:workspace:admin` or `workspace:delete:workspace:admin`. Viewing workspaces has an unsuffixed option as well. Per the granular-scopes reference in the Zoom plugin from Anthropic's knowledge-work-plugins repository, fetching one workspace, listing all of them, and listing additional workspace information for a time range share a single scope in plain or `:admin` form: `workspace:read:list_workspaces`.